Authoritative requirements for enterprise identity provider (IdP) authorization in the Model Context Protocol come from the current MCP specification and its changelog. The accepted proposal behind that design does not track later revisions: it was frozen when it became Final and is preserved only to document what was accepted at that point. That proposal is SEP-990, created on 2025-06-04, and where the protocol has changed since its finalization, an implementer will not see the change reflected in its text.